Tutoring sessions in a coding-school app last for hours, and the developer deletes the oldest turns to keep requests small. Some of those turns contain the call that started a slow autograder run.

Async tools on the Claude Messages API limit what can be deleted. A slow call gets a first `tool_result` with `status: "running"` and later results under the same `tool_use_id`, and the API reads a call's state only from the conversation. Two rules follow for `messages`:

- While the call is running, keep the call and all its results, including progress updates.
- After the call has ended, keep the call and its first result for as long as `messages` contain a later result of that call.

If the autograder's final result is still in the history, the original `tool_use` block and its first running result have to stay as well.